**Q: I'm new to Claude Managed Agents. If I want my agent to do its job every week, I assume I need to host my own cron server that kicks it off. Is that right?**

No, you don't need to build or host a scheduler. Scheduled deployments, which Anthropic released in public beta on June 9, 2026, handle the timing for you. A scheduled deployment pairs a Claude Managed Agents agent with a cron schedule, a recurring timetable such as your weekly one. Whenever that schedule fires, the agent starts a new session and completes its task. With a weekly schedule, that means one new session each week, started by the deployment itself rather than by a server you maintain.